**Can an allowed host reveal a vaulted secret to the agent?**

It can, if it repeats the secret in its reply. Claude Managed Agents does not redact responses on their way back into the sandbox, so a service that echoes what it received exposes the real value, and only trusted hosts should be allowed. The real value is never placed in the sandbox, which works with an opaque placeholder that is exchanged for the secret as a request to an allowed host goes out. This behavior belongs to vault credentials of type `environment_variable`.